**Q: Which read-only actions in Claude's browser toolset have the simplest inputs? I'd like to implement the easy ones first.**

Six member tools of the browser use tool (`browser_toolset_20260801`, declared in a Messages API request) observe a page with very little input:

| Member | Input | Default state |
| --- | --- | --- |
| `screenshot` | optional `tab_id` | enabled |
| `get_page_text` | optional `tab_id` | enabled |
| `read_console` | optional `tab_id` | disabled |
| `read_network` | optional `tab_id` | disabled |
| `find` | `query`, optional `tab_id` | enabled |
| `zoom` | `region`, optional `tab_id` | enabled |

A missing `tab_id` means the active tab. Your executor, the code in your application that drives the browser, runs all of them. The console and network readers can wait, because Claude is offered them only after you enable them in the toolset's `configs`.